**Removing or adding a shortcut in Claude Code**

Suppose `Ctrl+S` should lose its binding in Claude Code's chat input, and `Ctrl+E` should open an external editor there. One block in `keybindings.json` handles both. Removing a shortcut means giving its keystroke the value `null`; adding one means giving the keystroke an action name, here `chat:externalEditor`. The block's `context` is `Chat`, which stands for the main chat input.

```json
{"bindings": [{"context": "Chat", "bindings": {"ctrl+e": "chat:externalEditor", "ctrl+s": null}}]}
```